A company that runs IT helpdesks for its internal teams has a script that adds Claude to each new Slack support channel. One run fails on a bad setting, and the script marks the channel as never created. That record is wrong.

In the Claude Tag API, a beta for Claude Enterprise organizations only, a Set Up Slack Channel request does its work in two steps. It first sets the channel up and then applies the settings you sent. A channel setup error tells you that the first step succeeded and the second did not.

The script should read the new channel's ID from `error.details.slack_channel_id` in the error response and check the cause in `error.details.error_code`. One code needs care: after `slack_channel_set_up_settings_conflict` (status `409`), the channel might have been removed or replaced, so that ID is not reliable.